A developer at a biotech firm inherits a script that charges each department for its Claude Enterprise spending and also tracks active users. She has to build a second spending report and wonders whether to copy the old calls.

The script uses the Claude Enterprise Analytics API, and four of its endpoints under `/v1/organizations/analytics/` are legacy:

* `usage_report`
* `cost_report`
* `user_usage_report`
* `user_cost_report`

These cost and usage report endpoints remain supported, so the inherited script can keep using them. For the new report, she should use the Usage and Cost Analytics API, which Anthropic recommends for new integrations. Her existing Analytics API key, with the `read:analytics` scope, works there too. The guide "Migrate from the Claude Enterprise usage and cost reports" covers moving the old calls.

The active-user part needs no such move, because the API's other endpoints are not legacy.